**I'm moving about 1,300 crontab entries over to Claude Managed Agents, one scheduled deployment each. Will they all fit?**

They won't fit under the standard limit. Claude Managed Agents (beta header `managed-agents-2026-04-01`) allows a maximum of 1000 scheduled deployments per organization. A scheduled deployment runs an agent on a recurring cron schedule and creates a session each time it fires, so a one-to-one migration of 1,300 entries lands 300 over the cap. The count is for the organization as a whole. To go beyond 1000, contact Anthropic support, and do it before you script the migration so that you know how many deployments you can create.